**I've never written JSON Schema and it looks intimidating. Do I have to learn it before getting structured data from Claude in Ruby?**

You can skip writing it by hand. With the Claude Ruby SDK, you describe the shape as a class that extends `Anthropic::BaseModel`:

```ruby
class TicketSummary < Anthropic::BaseModel
  required :subject, String
  required :urgent, Anthropic::Boolean
end
```

Pass that class to `messages.create()` as `output_config: { format: TicketSummary }`. The SDK derives a JSON schema from the class and transforms it for Claude's structured outputs feature. When the response comes back, its `parsed_output` attribute holds the result as a typed Ruby object. Notice the type on `urgent`: a yes-or-no field is declared with `Anthropic::Boolean`, while text fields use plain `String`.